A developer at a utility company starts the next build step of a rewrite and finds that it will not proceed. Yesterday a domain expert rejected one tariff rule and set aside another, an important one, for a team conversation.

Both verdicts have consequences in the code-modernization plugin for Claude Code. A business rule marked wrong in review is not used as a test oracle, so it does not serve as the expected behaviour that tests check against. A high-priority rule under discussion stops the build commands until it is settled, which explains the halt. The developer needs to get that second rule settled before building resumes.

The plugin's live pane, an early-access feature enabled with `CLAUDE_CODE_ENABLE_FUNCTION_HOOKS=1`, lists both kinds of rule under **Attention**. Later x-ray notes, the analysis context attached when Claude reads legacy files, mention them as well.